**"Anthropic managed" versus "Google managed": managed in what sense? Both names start with "Claude Models on Google Cloud."**

The label names the company that operates the service. With Claude Models on Google Cloud (Anthropic managed), Anthropic operates the Claude API. With Claude Models on Google Cloud (Google managed), Google operates the Claude models as part of Google Cloud's Agent Platform.

Your side of the arrangement starts in the same place either way, because both offerings are ways to use Claude through your Google Cloud project. The operator shows in the API surface you call. The Anthropic managed offering exposes Claude API endpoints of the form `/v1/{endpoint}`, and the Google managed offering exposes Agent Platform prediction endpoints.